**Opening one build server and retiring another**

A platform engineer wants developers to have Claude work directly on a new remote build machine, and she plans to retire an old one on Friday. She manages the company's installs of Claude Desktop.

SSH sessions in Code fit this need. For third-party (3P) deployments, Claude Desktop v19.28495.1 (2026-12-15) moved them from beta to generally available. The defaults didn't change: on managed installs, SSH sessions stay off until hosts are listed in `sshHostAllowlist`, so she adds the new machine there.

The retirement needs timing. Since that release, removing a host from `sshHostAllowlist` also ends the work running on it, within minutes. She tells developers to finish their work on the old machine before she takes it off the list.